Advisory teams that want their time to go to clients and financial advice rather than admin are the audience for one of Anthropic's offerings. Anthropic's approach, as the company presents it, is for Claude to operate across the various systems that such a team already runs on. The offering built around this idea is called Claude for Financial Advisors.